**Q: The Claude Small Business plugin lists certain accounting and CRM tools next to each skill. We use different ones. Are we out of luck?**

No. The tools shown beside each skill in the Small Business plugin are defaults, and they don't limit what a skill can read. A skill is a set of instructions for a specific task, and when you customize the plugin you can point it at the tools your business really runs on. That might be another payment processor, another accounting tool or another CRM. The skill then reads from those instead of the listed ones. The plugin needs a Pro, Max, Ultra, Team or Enterprise plan.